**Code review: the answer contract for a scheduled Agent SDK reviewer (Python)**

The change under review defines what the Claude Cookbook scheduled repository reviewer returns.

```python
VERDICT_VALUES = [verdict.value for verdict in Verdict]  # "ok", "concerns"

FINDING_SCHEMA = {
    "type": "object",
    "properties": {
        "id": {"type": "string"},
        "file": {"type": "string"},
        "summary": {"type": "string"},
    },
    "required": ["id", "file", "summary"],
}

FIRST_REVIEW_SCHEMA = {
    "type": "object",
    "properties": {
        "review_id": {"type": "string"},
        "verdict": {"type": "string", "enum": VERDICT_VALUES},
        "findings": {"type": "array", "items": FINDING_SCHEMA},
    },
    "required": ["review_id", "verdict", "findings"],
}

CONTINUITY_PROPERTIES = {
    "previous_review_id": {"type": "string"},
    "previous_finding_ids": {"type": "array", "items": {"type": "string"}},
    "resolved": {"type": "array", "items": {"type": "string"}},
}

FOLLOW_UP_REVIEW_SCHEMA = FIRST_REVIEW_SCHEMA | {
    "properties": FIRST_REVIEW_SCHEMA["properties"] | CONTINUITY_PROPERTIES,
    "required": [*FIRST_REVIEW_SCHEMA["required"], *CONTINUITY_PROPERTIES.keys()],
}
```

*Using a schema: approved.* Programs consume every scheduled review, so JSON read by field is the right form. The Claude Agent SDK's `output_format` option accepts a JSON schema, and the reply shows up on `ResultMessage.structured_output` already in that shape.

*Closed verdict set: approved.* `Verdict` is a `StrEnum` with two members, `OK = "ok"` and `CONCERNS = "concerns"`, so the enum allows those two strings only.

*Required finding `id`: keep it.* All three top-level fields are required, and each finding must carry `id`, `file` and `summary`. The ids matter most, since a later review names them to prove that it carried the findings forward.

*Merged follow-up schema: approved.* The follow-up adds two pointers back to the first review, plus `resolved`, which lists earlier finding ids that no longer apply. Building it with `|` from `FIRST_REVIEW_SCHEMA` keeps the shared half in one place, so the two schemas cannot drift apart.